**Batch processing: what the discount costs**

Batch processing takes 50% off the price of work on Claude Platform, and output quality is not reduced. What it gives up is latency: the work may wait up to 24 hours. It is grouped with the free wins, the levers that cut spend without touching quality, but the delay is a real caveat. Jobs that need a prompt answer don't belong in a batch.